**Q: I'm new to this and mostly want QR Codes for some printed flyers. I think the Bitly plugin for Claude handles those too, not only links. Is that correct?**

That is correct. The Bitly plugin listed in the Claude marketplace includes five QR Code tools: `create_qr_code`, `get_qr_code`, `get_qr_code_image`, `update_qr_code` and `get_group_qr_codes`. For a flyer, the names most relevant to you are `create_qr_code`, for making the code, and `get_qr_code_image`, for retrieving its image. Note that `get_qr_code` and `get_qr_code_image` are two distinct tools. The set also has `update_qr_code` for changes and `get_group_qr_codes`, which is named for fetching a group's QR Codes.